**`general_harms` and `reasoning_extraction` refusals on the Claude API**

`general_harms` and `reasoning_extraction` are values of `category` in the `stop_details` of a Claude API refusal. A refusal in either category has only one route forward: remove the turn that was declined, rephrase it, or clear the history. Sending the request to a fallback model, the other general way to continue after a refusal, is not an option for these two. Abridged:

```json
{
  "stop_reason": "refusal",
  "stop_details": {"category": "general_harms"}
}
```